**Morning report is a pile of commit hashes and flag names**

*Claude Fable 5 runs overnight for me. Over coffee I get a wall of identifiers and invented labels, and the question I need to answer is buried. I'd told it to be brief.*

Ask for clarity first: a readability addendum for Claude Fable 5 says that when short and clear conflict, clear wins. It frames the last message after unattended work as your first look at any of it. The message opens with one sentence on the outcome and then gives the one or two things needed from you, each explained as if new. Vocabulary from the run is dropped unless re-introduced. On mechanics:

```text
Write complete sentences. Spell out terms. Don't use arrow chains, hyphen-stacked compounds, or labels you made up earlier. When you mention files, commits, flags, or other identifiers, give each one its own plain-language clause.
```